A logistics coordinator has shipping records in folders on her laptop, carrier conversations in Slack, rate sheets in Google Drive and tracking pages open in her browser. She wants an assistant that can work with these where they already sit.

Anthropic's Claude Cowork product guide describes Claude Cowork as "the place where work gets done." It meets work where it already lives, and the guide names three such places. The first is local files and folders, which covers her shipping records. The second is connected cloud apps like Slack and Google Drive, which covers her conversations and rate sheets once those apps are connected. The third is the browser, which Claude Cowork reaches via Claude in Chrome. Claude Cowork itself runs in the Claude desktop app.